Headers that the SDK sets itself are not exempt from the merge rule of the `anthropic` Python SDK 1.x. A custom header with the same name replaces the SDK's own, because the later entry wins and names are compared case-insensitively. The custom name may be all lower case, all upper case or mixed, and the outcome is identical. Custom headers come from `default_headers`, `extra_headers`, `with_options(default_headers=...)` or `ANTHROPIC_CUSTOM_HEADERS`.